**Q: A member can't find the "HIPAA configured" label in Claude Desktop's title bar. Does that mean the setup failed?**

Not necessarily. Restart Claude Desktop and open the account menu, which is the only place members who have unified Claude see the **HIPAA configured** label. If the account menu doesn't show it, check two causes in order:

1. **The wrong organization**: confirm in the account menu that the member is signed in with their work account. If the menu lists more than one organization, confirm that your Claude Enterprise organization is selected.
2. **The HIPAA configuration isn't applied yet**: ask the Primary Owner to check **Organization settings > Data and privacy**.